**Design note: delegated permissions in Claude's Microsoft 365 connector**

For work and school accounts, the Microsoft 365 connector relies on delegated permissions. Claude works on behalf of one individual user at a time and can access only what that user already has permission to view in Microsoft 365. Two colleagues who ask Claude the same question about a project can therefore draw on different mail, because each one's own access sets the boundary.

The default posture is read-only. Sending, creating, or updating content becomes possible only when write tools are enabled.

**Basic access.** Five permissions requested during authentication cover sign-in, identity, and continued access:

- `openid` lets the user sign in with an organizational account.
- `User.Read` signs the user in and reads the user profile.
- `profile` shows basic profile information.
- `email` shows the user's email address.
- `offline_access` maintains access to data.

The `email` permission is easy to misread. It concerns the address, not the messages in the mailbox.

**Outlook reading.** Messages are covered by separate permissions, among them these three:

- `Mail.Read` reads email messages.
- `Mail.ReadBasic` reads metadata: sender, subject, and date.
- `Mail.Read.Shared` reads emails in mailboxes the user has access to.

The last one shows the delegated model clearly. `Mail.Read.Shared` does not open every mailbox in the tenant to Claude; it extends reading to mailboxes that the signed-in user can already access. A member with delegate access to a team mailbox can have Claude search it, while a member without that access cannot.